**Worked example: following tool calls through Claude Code's auto mode**

Suppose a developer is using Claude Code with Claude Sonnet 4.6, one of the two models that auto mode supported at its March 24, 2026 launch. Auto mode lets Claude make permission decisions while a classifier reviews each tool call before it runs. Following Anthropic's launch instructions, the developer starts the CLI and then cycles to auto mode with Shift+Tab:

```
claude --enable-auto-mode
```

In the VS Code extension or on Desktop, the route would be to toggle the mode on in Settings -> Claude Code and then pick it from the session's permission mode drop-down.

**Call one.** Claude proposes an edit to a file. The classifier checks it for potentially destructive behavior, a category in which Anthropic lists mass deleting files, sensitive data exfiltration, and malicious code execution. If the classifier deems the edit safe, it proceeds automatically.

**Call two.** Claude proposes a command that would delete many files. If the classifier judges it risky, the command is blocked and Claude is redirected to a different approach.

**Repeated blocks.** Should Claude insist on actions that are continually blocked, the developer eventually receives a permission prompt.

These outcomes depend on a classifier that Anthropic says can be wrong. Had the developer's request been ambiguous, or had Claude lacked the context about the environment to know that an action might add risk, a risky call might still have been allowed. The reverse error is possible too, since a benign action may occasionally be blocked.